**Subagent thread is parked on a tool permission request. Interrupt before archiving, or not? (Managed Agents, Python)**

No interrupt is needed for that one. Claude Managed Agents (beta) archives a session thread only when it's `idle`, and a thread waiting on `requires_action`, meaning it needs something from your client, is treated as idle. Call archive directly.

The interrupt step is for a thread that's still running. Send `user.interrupt` with that thread's ID, then archive it:

```python
client.beta.sessions.events.send(
    session.id,
    events=[{"type": "user.interrupt", "session_thread_id": thread.id}],
)
archived = client.beta.sessions.threads.archive(thread.id, session_id=session.id)
print(archived.status, archived.archived_at)
```

Keep `session_thread_id` in the event. Without it, the interrupt hits every non-archived thread in the session, the primary thread included.